A parking-garage operator's TypeScript backend asks Claude to word its signage updates. The platform team already instruments the HTTP client, which stamps tracing headers on all outgoing traffic. The developer wants that layer alone to handle the headers, yet he still wants a trace record for each Claude request.

By default, the Anthropic SDK sends trace context and baggage headers with its requests. Its OpenTelemetry `propagation` option controls this behavior and starts out on. He can turn it off in code through that option or set an environment variable:

```bash
ANTHROPIC_OPEN_TELEMETRY_PROPAGATION=false
```

The SDK keeps emitting spans, its records of each request, so only the headers stop. Passing `openTelemetry` to the client would override the variable. Go names the option `option.WithOpenTelemetryPropagation()`, and Rust names it `OpenTelemetry::propagation()`. Every SDK has it except C#.